A canvas or offscreen canvas is the target for three Zoom Probe SDK renderers, WebGL, WebGL2 and WebGPU, while an HTMLVideoElement is the target for the `video-tag` renderer. Confirming that pairing, along with a renderer option key that matches the chosen renderer, is what the partner-built Zoom plugin's "Probe SDK Common Issues" guide recommends under "Video diagnostic fails to render". That entry applies when `diagnoseVideo` produces an error or leaves its target blank.